Wondering where the Claude Console lets you change which workspace you're viewing? Begin on a page that belongs to a workspace, such as Files (`platform.claude.com/files`), and look at the sidebar. A workspace on Claude Platform separates a project, environment, or team within an organization, and the sidebar control that moves you from one to another is the workspace picker.